Devraj is a freelance web developer who opens and closes Claude Code many times a day across weeks of client work. He wants to know how a memory tool keeps all those saved entries organized and how it separates this week's work from last month's.

The Remember plugin for Claude Code does this on two schedules. Hourly compression consolidates entries from the same day, so Devraj's many short sessions on a Tuesday are brought together. Daily consolidation then organizes everything into two kinds of files: "recent" files, which cover 7 days, and "archive" files, which hold older material. Both steps come after Claude Haiku has summarized the sessions into daily buffers. Together they produce the tiered daily logs that Remember keeps, with same-day entries, the past week and older work each at its own level.